NumbersGame MCP is built for bookkeepers and accounting firms, according to its Claude marketplace listing. A firm can connect several client companies under one login and invite its team, giving each user access to only the companies that the user works on. Every tool call, meaning each action that Claude performs through the plugin on QuickBooks Online or Xero books, is kept in a log.